Claude for M365 is scoped to Microsoft 365. Its Claude-powered add-ins cover four Microsoft apps: Excel, PowerPoint, Word, and Outlook. Google Docs, Google Sheets, and Google Slides are a separate topic, addressed in the support article titled "Use Claude in Google Docs, Sheets, and Slides" at https://support.claude.com/en/articles/16951679. A user whose files are in those Google apps should look there, since the Claude for M365 add-ins are for the Microsoft apps.